`idmp-ai` is the IDMP AI skill included in the TDengine IDMP Plugin for Claude. According to the plugin's marketplace listing, it is used to confirm AI availability and usable data, and to inspect chat sessions. The skill also generates recommended questions or panels, and it creates analyses or panels from prompts.